**My teammate says that signing in through the `ant` CLI only authenticates the CLI, and that Java code still needs an exported key. Is he right?**

He's mistaken, at least for the default client. In the Anthropic Java SDK, `AnthropicOkHttpClient.fromEnv()` accepts three credential sources, and the profile created by `ant auth login` is one of them. The other two are environment variables: `ANTHROPIC_API_KEY` and `ANTHROPIC_AUTH_TOKEN`.

```java
import com.anthropic.client.okhttp.AnthropicOkHttpClient;

// Resolves ANTHROPIC_API_KEY, ANTHROPIC_AUTH_TOKEN, or an `ant auth login` profile
var client = AnthropicOkHttpClient.fromEnv();
```

A developer who has already signed in with `ant auth login` can run this code and go on to the beta Claude Managed Agents calls under `client.beta()` without exporting a key first.